Priyanka is debugging a museum audio-guide editor. Her code reads the same field from every fragment of Claude's reply, and on some fragments that field is missing.

The fragments are content block deltas in the Claude Messages API, and each kind has its own `type` value and payload field. `TextDelta` has type `"text_delta"` and a `text` string. `InputJSONDelta` has type `"input_json_delta"` and a `partial_json` string. `CitationsDelta` has type `"citations_delta"` and a `citation` field, which holds a `CitationCharLocation`, `CitationPageLocation`, `CitationContentBlockLocation` or one of two more types.

```json
{"type": "text_delta", "text": "The east gallery"}
```

```json
{"type": "input_json_delta", "partial_json": "{\"room\": "}
```

Her fix is to check `type` first and then read the matching field: `text`, `partial_json` or `citation`.